Existing applicants for Code with Claude were the people Anthropic invited to its added May 7, 2026 event, since space was limited and in-person demand was high. Attending in person carried no charge for those who came. The event run on these terms was Code with Claude: Extended San Francisco.